# Troubleshooting: errors from Get Review Item

These entries cover `GET /v1/compliance/review/items/{item_id}`, the beta Compliance API call in the Claude API that returns a message Anthropic flagged for your organization.

## 404 Not Found

Three basic causes share this status: no such message exists, the message exists but isn't flagged, or your credential isn't able to read it. Even a flagged message can return 404 in two further cases. It may sit outside the organization that your credential belongs to, or it may belong to a user profile or Workspace of your end customer.

While checking the request, look at the `anthropic-user-profile-id` header too. A message recorded with a user profile should be requested with that profile's `uprof_...` ID in the header, and a message recorded with no profile should be requested without the header.

## 400 with a key or bucket code

Read `error.details.error_code` in the error body. Any of these three values means that access to your encryption key or your storage bucket was refused:

- `cmek_key_disabled`
- `storage_bucket_unreadable`
- `customer_storage_refusal_unattributed`

## 400 with `api_key_not_restricted_to_organization`

This code concerns the reach of your API key. The key spans all organizations under a parent, and that parent has the Compliance API switched off. To fix it:

1. Open the organization in which the existing key was created. That organization has the Compliance API on.
2. Create a new key there.
3. Pick "Only this organization" if the option appears.
4. Repeat the request with the new key.